**Compound filters and sorts in the Notion API**

Compound filters in the Notion API join several conditions with `and` or `or`, and they can be nested to two levels. Sorts are arrays that order results by a property or by a timestamp:

```
{"and": [c1, c2, ...]}
{"or": [c1, c2, ...]}

[{"property": "Name", "direction": "ascending"}]
[{"timestamp": "last_edited_time", "direction": "descending"}]
```

The notion-api skill in Anthropic's claude-tag-plugins repository shows these forms in its API reference.